A plumbing company has lost two hires early, and the owner wonders whether something goes wrong at the very start.

According to the onboarding reference of the hiring-screener skill, in Anthropic's Small Business plugin, a bad first day is the most common cause of a hire not sticking, and it is entirely preventable. The reference says the failure is almost always the same: the hire's access does not work and nobody knows what they should be doing. It calls for a specific day-one schedule and gives this example:

```
7:00  Ray - welcome, paperwork, walk the shop
8:00  Marcus - truck, tools, inventory
9:00  Ride along with Marcus, 3 service calls
3:00  Ray - questions, what week 1 looks like
```

Each line has a time, a named person and an activity, which the plumbing company can fill with its own staff and jobs.